**Q: My team's slash commands have wildly inconsistent one-line summaries in `/help`. Some are a single word, some run on forever. Is there a house style for Claude Code?**

The frontmatter reference in Anthropic's plugin-dev plugin gives one for the `description` field, which supplies that `/help` text. It advises four things: keep it under 60 characters, open with a verb such as Review, Deploy or Generate, be specific about what the command does, and leave out redundant words like "command" or "slash command".

Its good example:

```yaml
description: Review PR for code quality and security
```

Among its bad examples, "This command reviews PRs" carries an unnecessary "This command", and "Review" alone is too vague. It also rejects "A command that reviews pull requests for code quality, security issues, and best practices" as too long.